Client tools and server tools differ on the Claude API both in where they run and in how they are priced. A client tool, such as a user-defined function or the Anthropic-schema `bash` and `text_editor` tools, runs in the developer's application, and a request that uses one is priced like any other Claude API request, by tokens. A server tool, such as `web_search` or `code_execution`, runs on Anthropic's infrastructure and can incur additional charges that depend on its specific usage.